**Will an update land in the middle of my work?**

Helen administers developer tooling for a logistics company. One of her engineers avoids long Claude Code sessions, afraid that a new release will swap in halfway through and make a turn slow and expensive.

That doesn't happen. Claude Code's auto-update downloads new versions in the background, but it applies them on the next launch and never mid-session. An upgrade does have a cost: a new version typically changes the system prompt or tool definitions, so the prompt cache, which lets the API reuse the unchanged start of a request, has to be built from the top. The engineer meets that cost as an uncached first turn after restarting, at a predictable moment.

If Helen wants to control when upgrades apply, she sets:

```
DISABLE_AUTOUPDATER=1
```